**Which telemetry span shows what Claude actually did to a document in Office?**

*We just pointed Office agents at our own OpenTelemetry collector. I can see the traces, but where do I look to find the actions taken on a workbook or deck?*

Look at `agent.tool_execution`. Office agents emit one of these spans for every tool call, and it is the primary record of the actions the model took against the Office document. Its SpanKind is INTERNAL. In the trace tree it sits under `agent.stream`, the span for an API call to Claude, which in turn sits under `agent.query`, the root span for one user turn. Custom collectors are available to Claude Enterprise organizations and to direct-provider deployments (Amazon Bedrock, Google Vertex AI, or a gateway).